**I've searched every `/rooms/...` path and can't find where to add a background image or a signage video for Zoom Rooms. What am I missing?**

The file endpoints don't start with `/rooms`. They belong to the Zoom Rooms Content tag, but they use two prefixes of their own, as the Rooms reference in the Zoom plugin for Claude shows:

```
POST /zrbackground/files       # AddZoomRoomsBackgroundImageLibraryContent
PUT  /zrbackground/files       # UpdateZoomRoomsBackgroundImageLibraryContent
POST /zrdigitalsignage/files   # Adddigitalsignageimageorvideo
PUT  /zrdigitalsignage/files   # Updateadigitalsignageimageorvideofile
```

`/zrbackground/files` handles background image library content, and `/zrdigitalsignage/files` handles digital signage images and videos. On both paths, `POST` adds and `PUT` updates. The names beside each path are the operation IDs from Zoom's OpenAPI document.